Priya, a startup founder, wants to promise her board twelve launches this half. Her three engineers privately think that seven is realistic. She wonders whether the longer list would look more ambitious.

The roadmap-update skill in Anthropic's product-management plugin comes down on the side of the shorter list. In its words, it is "Better to commit to fewer things and deliver reliably than to overcommit and disappoint." The skill also tells Claude to flag capacity issues early and to say so if the roadmap has more work than the team can handle. Capacity here means the working time available for planned work, and the skill cites a common rule of thumb that engineers spend 60-70% of their time on planned features.

If Priya pastes her twelve items into `/roadmap-update` and they exceed what three engineers can handle, the skill calls for Claude to say that plainly.